**Decision Guide: Picking a Drafting Skill in Discord Messages Skills by Automations.app**

The Claude marketplace plugin Discord Messages Skills by Automations.app divides Discord writing among separate skills. Four questions help match a piece of writing to one of them. The capabilities below are those given in the plugin's listing.

**Is the message telling the community about a release, a product change or something important?** Choose `discord-announcement-writing`. It handles community announcements, release notes, product updates and important notices, and it relies on verified availability, impact and reader instructions.

**Does the message concern an event?** `discord-community-event-promotions` is the match. Its range runs from promotion copy and reminders to agendas, cancellations and attendance copy. Drafts from this skill carry exact time zones and verified access details.

**Will the text open an organized discussion or support topic in a forum?** Turn to `discord-forum-post-design`. It drafts the post's title and first message, along with useful tags and follow-up questions, for organized community discussions and support.

**Is the goal to collect members' opinions?** Use `discord-feedback-poll-design`, which designs neutral feedback prompts, poll questions and follow-ups whose results can be interpreted. It does this without coercion, without collecting identities and without fake engagement.

Some jobs draw on more than one skill. A product launch paired with a community event could use the announcement skill for the release notes and the event skill for the reminder. A poll asking what members thought of the event would fall to the feedback skill.